**Decision guide: does PDF support in Claude on Amazon Bedrock fit the job?**

Claude on Amazon Bedrock accepts PDF files in a message and works with them as readily as it works with images. The questions below match common needs to that capability.

*Is the goal a short version of a long document?* Send the PDF with a request for a summary. Extracting and summarizing key information is one of Claude's PDF tasks.

*Does someone need a particular answer from the file?* Send the PDF with the question, since Claude answers specific questions about a document's content.

*Is the interest in how the document is organized?* Claude can analyze a PDF's structure and formatting as well as its wording.

*Does the file run to many pages, or combine text with pictures?* Both cases are covered. Claude analyzes the whole PDF, processes multi-page files efficiently, and handles complex layouts, images and structured information. As one illustration, Claude Academy gave it a PDF of Wikipedia's Earth article, and Claude produced a summary of it.

*Should the response point back to where its statements come from?* Combine PDF processing with citations, a feature that lets Claude reference specific parts of the document in its responses. This makes PDF processing particularly useful for research, document analysis and content extraction.

In summary form, summarization, question answering and document analysis are served by sending the PDF itself, and citations are the addition to consider when readers want references to exact parts of the file.